Anyone looking for the earlier HTTP GET endpoint in the Model Context Protocol (MCP) will find that version 2026-07-28 has put a JSON-RPC request in its place. With that request, a client's long-lived notification channel behaves consistently whether the connection runs over HTTP or over STDIO. The replacement is the method `subscriptions/listen`, defined by the type `SubscriptionsListenRequest`.